Room for one more pod is something a cluster needs during a Helm rollout of a Claude Enterprise MCP tunnel, since the rollout adds a pod. Check for that room when the new pod's status is `Pending`. Some statuses fall outside the listed ones such as `Init:Error`, `Init:0/1` and `CrashLoopBackOff`. For those, the thing to correct before applying the change is whatever `kubectl -n mcp-tunnel describe pod <pod>` names.